**Finding available seat tiers and creating your own**

*Q: I own one organization in our agency's Claude for Government deployment. How do I find out which seat tiers I can hand out, and am I allowed to define a new one for my team?*

Open the Tiers page for your organization in the web portal. It lists the seat tiers available to your organization. A seat tier decides which models a member can use and how much, and you assign one from the Seat tier dropdown on the Users page.

Whether you can define a new tier depends on your tenant, which is your agency's overall deployment and is managed by tenant administrators. The tenant can let your organization create its own tiers.